Roughly 6-8 minutes of wall time yields 36 seconds of talking-avatar video, by the estimate in the QuickDesign skill's UGC video pipeline document. The total adds up three parts: rendering Segment 1, rendering the slowest of the remaining segments, and concatenating the clips. Only the first Seedance 2.0 segment must run on its own, since its audio anchors the voice of the others; Segments 2..N are independent of one another and are generated in parallel.